# Glossary: The Vocabulary of Claude API Error Handling

These terms describe failures seen through the Claude API SDKs. Python names are given as examples, and they assume the latest version of the SDK.

**HTTP status.** The number attached to the API's response, such as 429. On a caught `anthropic.APIStatusError`, it is `e.status_code`.

**Error type.** The `error.type` field of the error, such as `overloaded_error`. Python exposes it as `e.type`.

**Error details.** The `error.details` object, which some errors include and others omit. Python exposes the whole object as `e.details`.

**Error code.** A value such as `enforced_spend_limit_reached`, stored at `error.details.error_code` and read in Python as `e.error_code`. Some errors carry no code.

**SDK retries.** Further attempts that the SDK may make by itself. An error surfaces in application code only once those attempts, if there were any, have failed.

**Error event.** The way the API reports a failure in a stream that is already running. The response went out with a 200 when the stream began, so the error's status is either that 200 or absent. A handler written for one status, or for one error code's class, never matches it. The SDK also makes no retry for this request.

**Catching by kind.** Choosing a handler by error code, HTTP status or connection failure. This approach covers requests that fail before any stream has started.

**Inspecting the event.** The approach for errors that arrive after the stream has started. The code compares `error.type` with the types documented for HTTP errors, or compares the error code value with the code it wants to handle.